A homework helper for university students lets Claude open links that students share. Most links are short articles, but one student shared a long research paper, and that single request used far more tokens than the developer had planned for.

The web fetch tool on the Claude API has a parameter for this case: `max_content_tokens`. It sets a limit on fetched content, which guards against accidentally pulling in something large enough to consume excessive tokens.

The limit matters because web fetch has no fee of its own, so its whole cost is the standard token price of what enters the conversation context. A 500 kB research paper PDF runs to about 125,000 tokens, while an average 10 kB webpage is about 2,500. The developer should choose a `max_content_tokens` value that suits both what the students need to read and the app's budget.